**Letting late activities land before you compare**

Activities that arrive late would look like gaps if you compared them too soon, so the Security posture comparison waits for the daily re-read of the Activity Feed to finish. After that, it needs the linked organizations, which the Compliance API's List organizations call identifies by `uuid`, and it makes a single Security posture endpoint call for each. Keep a list of those that answer 200. The timestamp that defines an organization's first run is the `evaluated_at` of its earliest 200.